# Where a change enters the prompt decides what the Claude cache loses

Prompt caching on the Claude API treats a request as three stacked levels: `tools` first, then `system`, then `messages`. Invalidation runs forward only. Whatever level a change touches is lost, along with all the levels behind it, and earlier levels survive. Most invalidation rules can be understood by asking where a setting lands in this order.

Tool definitions sit at the front. Altering a name, a description or a parameter therefore discards the tools, system and messages caches together.

Some settings look unrelated to the system prompt and still modify it. Enabling or disabling web search does so, and so does enabling or disabling citations. Each keeps the tools cache and invalidates the other two. Switching between `speed: "fast"` and standard speed produces the same pattern.

The thinking configuration is the case in which position depends on the model. The mode, and `budget_tokens` in extended mode, are rendered into the prompt itself. Changing them always invalidates message blocks. Models that render the configuration ahead of the tools and system prompt lose those caches too.

A change can also begin partway through `messages`. Thinking blocks from earlier assistant turns are part of the cached prefix, and the API drops a thinking block that is not preserved on a given request. On that request, the prefix differs from the dropped block's position onward, which affects the messages cache and spares tools and system. The cache stays intact when the blocks are ones that the receiving model can read and they are passed back unchanged.